Fixes that address only extreme, pathological inputs instead of the whole population of cases are a predictable outcome of one setup mistake in eval-driven tuning of a Claude API prompt. The mistake is filling the train slice exclusively with the cases that scored worst at baseline. Whatever reads that slice to propose changes never encounters an ordinary case, so its work is aimed at the tail. In a hillclimb (repeated rounds of eval-guided edits), that reader is called the analyzer.